**Q: We have a legacy desktop app with no API. Does Claude have a feature for operating it through the UI, and what do I have to set up?**

Yes, computer use. It lets Claude interact with a desktop through screenshots, mouse and keyboard. It is a client-side tool, which means your application supplies the environment and executes each action Claude requests. Anthropic does not host the desktop. That environment must be sandboxed: use a dedicated virtual machine or container with minimal privileges and install the app there. To enable the feature on a supported model and platform, add the computer toolset, `{"type": "computer_toolset_20260801"}`, to `tools`. In Python or TypeScript, begin with the SDK's computer toolset class (beta).